A procurement director missed the deadline to cancel a software subscription last quarter. Before her legal colleagues adopt a new contracts tool, she asks what it keeps track of and which agreements it handles.

The commercial-legal plugin in Anthropic's claude-for-legal repository describes itself in the orientation that its cold-start interview gives once the user has picked quick or full setup. It maintains four things: a practice profile (playbook positions for the team's side and an escalation matrix), a renewal register with cancel-by dates, a deviation log, and a playbook proposal queue. The renewal register is the part that bears on her missed deadline.

The plugin runs NDAs, vendor agreements, SaaS subscriptions and renewals against the team's playbook, meaning its negotiating positions, and its escalation matrix. Every output is a draft for attorney review, not a legal conclusion.